**What steps does the Zoom plugin's Contact Center iOS preflight runbook go through, and in what order?**

The Contact Center iOS 5-Minute Preflight Runbook, part of the partner-built Zoom plugin in anthropics/knowledge-work-plugins, has eight numbered parts. Five confirmations come first: the integration surface, the required credentials, the lifecycle order, event and state handling, and cleanup together with upgrade posture. After those, it has you run quick probes and then apply a fast decision tree that maps symptoms to likely causes. The eighth part, source checkpoints, points to Zoom's official Contact Center iOS docs and to raw docs in the repo.